**When Claude Tag can't confirm a Slack channel is free of guests**

Before replying in a Slack channel, Claude Tag checks for guest accounts. If the channel's scope has **How should Claude work in channels with guests** at **Restrict**, the default, and Claude can't verify who the members are, it declines. Sharing across an Enterprise Grid organization is the usual reason verification fails. The refusal begins "This channel is shared across multiple workspaces" and goes on to say that Claude "can't verify whether it includes guests". An admin should read it as a guest-check result, since workspace sharing alone doesn't produce it.